**Q: I'm new to this. How does our connector learn whose sign-in assertions to trust for a given customer?**

The customer's administrator tells you by registering trusted issuers. An issuer is the party that signs the identity assertion, the JWT that Claude presents to your authorization server under Enterprise Managed Auth. It is either the customer's identity provider or Claude.

Registration can happen in two places. The administrator can enter the issuer in your product's admin settings, or register it from Claude through express admin setup, in which they click **Connect** and approve one consent screen. Express admin setup is the recommended route. Enterprise Managed Auth is available to organizations on Claude Team and Enterprise plans.